**Serving the MCP Inspector UI over `https` with no proxy**

A reverse proxy is not required to get the MCP Inspector's web UI onto `https`, because the Inspector can serve it that way itself. Bear in mind that an `https://` page blocks the default `http://<bind host>:6275` MCP Apps sandbox address as mixed content, so MCP Apps need `MCP_SANDBOX_FULL_ADDRESS` under TLS. To turn on the built-in TLS, set `INSPECTOR_TLS_KEY_PATH` and `INSPECTOR_TLS_CERT_PATH`.